**Which Claude Code settings decide where our engineers can get plugins, skills, and agents?**

Four keys in Claude Code's managed settings, which a platform or IT admin owns, control this:

- `strictKnownMarketplaces` is an allowlist that determines which plugins can be installed.
- `disableSideloadFlags` rejects, at startup, the flags that would load a plugin, agent, or MCP config for one run.
- `strictPluginOnlyCustomization` blocks skills and agents kept in a home directory or a repo's `.claude/` folder.
- `syncClaudeAiPlugins`, set to `false`, stops the plugins enabled for an engineer's claude.ai account from being downloaded and loaded.

Together they look like this:

```json
{
  "disableSideloadFlags": true,
  "strictPluginOnlyCustomization": ["skills", "agents"],
  "strictKnownMarketplaces": [
    { "source": "github", "repo": "example-corp/approved-plugins" }
  ],
  "syncClaudeAiPlugins": false
}
```